**Self-check: true or false on Managed Agents outcomes**

Each statement concerns outcomes in Claude Managed Agents, the beta feature in which an agent iterates on a deliverable that a grader scores against a rubric. A verdict is reported in the `result` field of `span.outcome_evaluation_end`.

**1. The agent stalls between iterations unless it receives a `user.message`.** False. Such messages can direct the work, but the agent proceeds alone until it succeeds or exhausts its iterations.

**2. After `max_iterations_reached`, the grader takes one last look.** False. Evaluation is over at that point. One acknowledgment turn follows, and then the session becomes `idle`.

**3. A rubric that conflicts with the description can produce `failed`.** True. That result means the rubric does not apply to the deliverables, and the session moves to `idle`.

**4. Deliverables are fetched through the Files API.** True. The agent writes them to `/mnt/session/outputs/` in the sandbox. You list them with the session ID as `scope_id` and download each by its ID.

**5. The `scope_id` filter needs no special header.** False. The list request must carry `managed-agents-2026-04-01`. In the Python SDK, the listing therefore uses the `beta` namespace, while the download below uses `client.files`:

```python
files = client.beta.files.list(scope_id=session.id, betas=["managed-agents-2026-04-01"])
if files.data:
    client.files.download(files.data[0].id).write_to_file("/tmp/output.txt")
```

**6. An empty list on an idle session proves that nothing was produced.** False. Files can show up a few seconds after the session goes idle, so repeat the listing after a brief delay.

**7. A listed file might still be uploading.** False. Its presence in the list means the upload is complete.